**Ask the agent builder: "What if the advisor is wrong?"**

*Our coding agent uses Claude Haiku 4.5 as executor with the beta advisor tool (header `advisor-tool-2026-03-01`) and Anthropic's alternative Haiku coding prompt. Yesterday the advisor said our date parser mishandles time zones, although the executor's own tests passed. When is the executor supposed to overrule the stronger model?*

Green tests are not enough. The prompt tells the executor to give advice serious weight, and it addresses your case directly:

```text
A passing self-test is not evidence the advice is wrong -- it's evidence your test doesn't check what the advice is checking.
```

If the suite never feeds the parser a time zone, it cannot clear the parser of a time zone bug.

Two things do justify adapting. One is empirical failure: the executor carried out a recommended step and it did not work. The other is primary-source evidence against a specific claim, as when the file or the paper plainly states something different.

A related situation gets its own procedure. Suppose the executor had already pulled data suggesting all inputs arrive in one zone, and the advisor recommends the opposite assumption. The executor should not change course quietly. It makes one further advisor call that lays out the disagreement: "I found X, you suggest Y, which constraint breaks the tie?" The advisor had that evidence in the transcript but may have weighted it too lightly, and reconciling costs less than committing to the wrong branch.

If the objection came at the end of the task, the parser should already have been on disk. The prompt has the executor write, save or commit before its completion-time consult, since that call takes time and a session that ends partway through keeps only what was made durable.